`pdfjsLib.getDocument()` in pdfjs-dist, the package of Mozilla's PDF.js library, loads a PDF. It returns a loading task, and awaiting that task's `.promise` yields the document. On the document, `numPages` gives the page count and `await pdf.getPage(1)` returns the first page, because page numbers start at 1. The PDF skill reference in Anthropic's anthropics/skills repository begins its rendering example this way:

```javascript
import * as pdfjsLib from 'pdfjs-dist';

async function renderPDF() {
    const loadingTask = pdfjsLib.getDocument('document.pdf');
    const pdf = await loadingTask.promise;

    console.log(`Loaded PDF with ${pdf.numPages} pages`);

    const page = await pdf.getPage(1);
}
```